A logistics team runs a dispatch agent on Amazon Bedrock and plans to use Claude Fable 5.2. Having seen Bedrock among the platforms that can summarize history while keeping recent reasoning valid, the developer assumes this model is covered.

The feature is the append-only form of on-demand compaction (beta `compact-2026-09-04`), in which thinking in the kept turns stays valid under preserved thinking. Claude in Amazon Bedrock (`bedrock-mantle`) does have the form, but the supported models differ by platform. Treat it as unavailable for any model that the docs don't list on the platform in use. On Amazon Bedrock, Claude Fable 5.2, Claude Mythos 5.2 and Claude Mythos 5.1 are such cases.

The team should check the exact model and platform pair in the Availability section of `https://platform.claude.com/docs/en/build-with-claude/compaction-thinking-blocks`. Without the form, the remaining approaches are to measure and decide, or to freeze and replay.